The customer in a Claude Platform OAuth (beta) billing connection is represented by a user profile that lives in the app developer's organization and hasn't been archived. Approval comes from an administrator and covers an entire organization, while the connection's requests route to whoever owns the OAuth app. A pushed authorization request (PAR) encodes these three points, in that order, as `user_profile_id`, `connection_type=organization_shared` and `connection_auth_target=platform`.